Lloyd, The L Suite's plugin in the Claude marketplace, connects its users with the collective knowledge of 5,000+ in-house counsel in The L Suite community, according to The L Suite's own listing. That listing describes the knowledge as "cited & sourced". Only members of The L Suite have access to the plugin.